One platform lists Claude's MCP connector for the Messages API alone, with no Managed Agents entry: Microsoft Foundry. A team running Claude there can connect to remote Model Context Protocol (MCP) servers by sending `mcp_servers` and a matching `mcp_toolset` in its Messages API requests. Any model works for this, and the status is beta. Plans that depend on declaring MCP servers on a Managed Agents agent have no listed support on Foundry.